Claude Cowork has a two-part system surface, as Anthropic Deputy CISO Jason Clinton describes it. One part is an execution environment, possibly remote, that handles orchestration, MCP (connector) calls and outbound network requests. The other is a local bridge for file and screen access. The desktop app remains required for local file access, browser use and computer use, because those capabilities reach the local machine directly and need the app to do so.